Someone building a Model Context Protocol (MCP) client needs a dependable way to find publicly available servers, judge them, and install them. End users want the same thing, and so do sub-registries, which redistribute server metadata. An open catalog and API exists to let these parties discover, evaluate, and install servers confidently: the official MCP Registry. Building and maintaining it is the job of the MCP Registry Working Group.